User profile IDs on Claude Platform are valid across workspaces. The user profile, which represents one end customer, is owned by the organization as a whole, so its ID works on requests sent through any workspace in that organization. For this reason, don't create a user profile for a workspace. One case breaks the pattern: a workspace that has a different user profile attached. That attachment is fixed, and you can neither replace nor remove it.